**Incident review: a long Python job that ran on the wrong credential, then on an expired one**

*Setup.* A developer wanted a Python SDK script to call the Claude API with the OAuth token from their `ant` CLI login. They launched it like this:

```sh
eval "$(ant auth print-credentials --env)"
python my_script.py
```

*Fault 1: the variable was never exported.* `--env` emits .env format: it sets `ANTHROPIC_AUTH_TOKEN`, plus `ANTHROPIC_BASE_URL` when the profile has one, as bare `KEY=value` lines. No `export` keyword is included, so `set -a` is needed to pass the values to child processes.

*Fault 2: an old key took priority.* The shell still held `ANTHROPIC_API_KEY`. With both variables set, the API key wins over the token, so it has to be unset before the `eval`.

The corrected launch:

```sh
unset ANTHROPIC_API_KEY
set -a; eval "$(ant auth print-credentials --env)"; set +a
python my_script.py   # SDK picks up ANTHROPIC_AUTH_TOKEN
```

*Fault 3: the token aged out.* The job then worked at first and failed partway through. The token is short-lived, and nothing refreshes it automatically once it has been passed through an environment variable. A long-running script must run `ant auth print-credentials` again before expiry; that command refreshes the token itself when a refresh is needed.

*Ruled out.* The developer suspected a missing beta header. The Python SDK, like the TypeScript SDK, adds `anthropic-beta: oauth-2025-04-20` on its own when it uses an OAuth or federation token. Adding that header by hand is something to try for raw HTTP calls that answer 401.